A finance app has a feature where a manager asks which of 20 employees overspent their budgets. The first version fetches expenses one person at a time. That traditional approach needs 20 separate model round trips, and it drags thousands of expense line items into Claude's context along the way.

Programmatic tool calling on the Claude API handles the same question with a single script that Claude writes and runs in a code execution container. The script performs all 20 lookups, filters the results, and returns only the employees who went over their limits. What Claude has to reason over shrinks from hundreds of kilobytes to a few lines.

The developer includes the code execution tool, version `code_execution_20260120` or later, and marks the expense lookup tool with `"allowed_callers": ["code_execution_20260120"]` so that Claude's code can call it.